**How to prepare for the escalation questions in the employment-legal setup interview**

The employment-legal plugin in Anthropic's claude-for-legal repository is configured through its cold-start-interview skill:

```
/employment-legal:cold-start-interview
```

These steps get your answers ready in advance.

**1. Know where your people are.** The skill has Claude begin by observing that "it depends" is the honest answer in employment law more often than in any other practice area. Claude says it cannot tell you anything useful until it knows where your people are and what you have already dealt with.

**2. Find your team's shared policy.** After you state your practice setting, Claude asks for an escalation matrix or delegation-of-authority policy set at team or department level. Paste it or link it. Claude treats it as the baseline and takes up your personal overrides in a separate question.

**3. Decide who receives senior sign-offs.** You will be asked where a matter goes when it needs someone more senior. The listed cases are a termination carrying discrimination or retaliation risk, an escalating investigation, a classification call at the edge, an accommodation denial, and any decision above your authority. Reply with a name, a role such as the GC or head of HR, or "I decide myself". The answer is stored under `## Practice setting` or within `## Who we are`, and it routes escalation for /termination-review, /worker-classification, /investigation-open and all other skills.

**4. Adjust if you are solo or at a small firm.** In that branch Claude skips or rewords the chain-of-approval questions and asks when you bring in outside counsel or a colleague for a second opinion. The profile records escalation as "consult", not "route for approval". The finished table shows outside counsel, an insurer or "no further escalation" in place of internal tiers.